Review & Package is Phase 5, the last phase of Anthropic's create-cowork-plugin skill. Claude is told to summarize each component created and its purpose, ask whether the user wants adjustments, and then check the plugin structure with this command:

```
claude plugin validate <path-to-plugin-json>
```

If the command is unavailable, for example when running inside Cowork, Claude verifies the structure manually and reports what passed and what didn't, the same way the CLI validator would. Any errors are fixed before packaging.